**How is the Zoom Video SDK React Native wrapper put together? I'm trying to figure out where to start.**

It follows a provider/context pattern combined with helper objects, according to the Zoom plugin, a partner-built Claude plugin in Anthropic's knowledge-work-plugins GitHub repository. Two pieces anchor the design. `ZoomVideoSdkProvider` is the provider, and its job is to bootstrap the SDK lifecycle. `useZoom()`, or the handler, is what exposes the helper modules, which are objects grouped by area such as session, audio, video and chat. So the provider gets the SDK going, and your code reaches the individual helpers through `useZoom()` or the handler when it needs to call one.